A yoga studio owner asks a contractor for a booking tool that sets up a video class when a session is added, changes it when the time moves and removes it when the class is cancelled. Several instructors host classes under their own logins.

Zoom's classic OAuth scopes, the permissions an app requests, include two write scopes for meetings. The reference in the Zoom plugin for Claude describes `meeting:write` as "View and manage your meetings" and `meeting:write:admin` as "View and manage all user meetings". Their lists of associated APIs are identical and include Create a meeting, Update a meeting, Delete a meeting, Update meeting status, Create a meeting's invite links and Create a meeting template from an existing meeting. A tool acting on one instructor's own classes fits `meeting:write`, while one managing every instructor's classes fits `meeting:write:admin`.